**The load-bearing assumption of the staircase walk**

The load-bearing assumption of the staircase walk, a search across Claude model tiers and effort settings for the cheapest acceptable configuration, is that quality rises with model tier when effort is held fixed. It held in every measured pair, and it should be named in the search plan. Where it bends, the walk mis-prunes, discarding cells that it should have kept. The registered confirm run exists partly to catch that error.